The arrival of `external_key.failed` starts a one-hour clock for retesting. This event, from Claude Platform organization webhooks (beta, Claude API), reports that your key management service keeps refusing a customer-managed encryption key. Messages API requests can go on succeeding for up to 1 hour after the key stops working, so a test request that succeeds should be repeated an hour after the event. The delay runs the other way too: an error can linger for a few minutes once the key is fixed.